# Decision guide: may a skill read another matter's files?

This guide applies to the regulatory-legal plugin in the anthropics/claude-for-legal repository, where the matter-workspace skill keeps each client engagement (a matter) in its own folder under `matters/`. Access across those folders depends on the `Cross-matter context:` flag in the practice-level CLAUDE.md, the file that holds the practice profile.

**Is the flag `off`?** This is the default. According to the matter-workspace skill, a skill working in matter A then never reads files in `matters/B/` for any other B. The skill calls this "the confidentiality guarantee the setting exists to provide."

**Is the flag `on`, with no request from the user to look across matters?** Only the active matter is loaded. Turning the flag on does not change that default.

**Is the flag `on`, and has the user explicitly asked for a cross-matter view?** A skill may then read across matter folders. The skill's own example of such a request is "compare our position on liability caps across the last five vendor matters".

**Is one of the matters marked heightened or clean-team?** These are the two confidentiality levels besides standard. Such a matter's `matter.md` has a Notes on confidentiality section that records why the level applies, who may see the files, and whether cross-matter context is permissible for that matter even when the flag is globally on.

**Who judges whether cross-matter reading is appropriate?** The matter-workspace skill does not make that decision; it reads the flag and obeys it. Its role in outputs is similarly narrow. It does not auto-route them. It tells the substantive skill, the one doing the legal work, which folder is active, and that skill decides where to write and what to put there.